**Q: In which situations is it reasonable to give up streaming on self-hosted Claude Managed Agents? I'd like to avoid it unless there's a real reason.**

Two model gateway problems call for it, and in both it's the fallback.

The first is a gateway that refuses streamed calls. Its symptom is that every turn fails while streaming is on. Try to make the gateway accept streamed calls, and turn off streaming if you can't.

The second is a gateway that buffers replies. Here only long replies fail: a reply held past `limits.stream_idle_timeout` (5 minutes by default) causes retries until the turn fails, and each attempt might be billed. Disable buffering, and turn off streaming only if that's impossible.

Either way, you need raised read timeouts on the gateway and its proxies, the `gateway` provider, and `inference.gateway.streaming` set to `false`.